A delivery manager is preparing a short note for her steering group about why a new permit-tracking application might reach users sooner than earlier projects did. She is looking at Pega Blueprint, an AI-powered application design tool with a connector in the Claude marketplace. Its listing claims that teams use Blueprint to move from initial concept to a working application "far faster than traditional design approaches allow." In her note she attributes that statement to the listing. She can also describe the route that the connector offers: a user gives Claude a plain-language idea, Claude calls the Blueprint tool to produce a full design in one step, the design is refined in dialogue, and it is then carried into the Pega Platform for build.